The `tools` list renders at position 0 of a Claude API prompt, ahead of `system` and `messages`. Since prompt caching is a prefix match, adding, removing or reordering a tool mid-conversation invalidates the entire cache. Serialize tools deterministically by sorting them by name. An application with "modes" should keep one tool set, and either give Claude a tool that records the mode transition or pass the mode as message content.